Having already approved a company background document, a sector head wonders whether that text will come back reworded in the final report, forcing her to review it all over again.

Under the initiating-coverage skill, in the equity-research plugin of Anthropic's anthropics/financial-services repository, it should not. Task 1 of the skill produces the company research document of 6-8K words, and Task 5 (Report Assembly) builds the final report. The Task 5 reference lists "Rewriting Task 1 content" first among its numbered pitfalls and tells Claude not to rewrite those words. Claude is to use them almost verbatim, only reformatting them and adding charts.

The instruction also directs where new writing goes. Claude's effort is meant for the quantitative parts of the report: projections, scenarios and valuation.